**Printing the ID and display name of every Anthropic Skill**

A Python script can look up the identifiers of Anthropic's pre-built Agent Skills at run time, getting back `pptx`, `xlsx`, `docx` and `pdf`. It does so by querying the Skills API, part of the Claude API, and looping over `skills.data` to read `id` and `display_name` from each entry. With imports and setup of `client` already done, the method to call is `client.skills.list`:

```python
# List Anthropic-managed Skills
skills = client.skills.list(source="anthropic")

for skill in skills.data:
    print(f"{skill.id}: {skill.display_name}")
```